**`restricted network access` in a fallback credit error**

`restricted network access` appears in one of the token errors of fallback credit, the Claude Platform beta (header `fallback-credit-2026-07-01`) that lets a refusal's token be redeemed on a retry to another model:

```text
fallback_credit_token: cannot be redeemed from a sandbox with restricted network access; retry without it
```

The status is 400 `invalid_request_error`. What it describes is the sender: the retry came from code running in a sandbox whose networking is limited. As the message itself instructs, remove the token and retry.